A legal-drafting firm keeps its claude.ai plugin in a Git repository, and the automated check on the newest version came back without any verdict. Reading the version through the Plugins API on Claude Platform shows `content_scan.status` as `errored` and `reason` as `scan_invalid_archive`. The content scan refused or could not process the archive, so running it again does not help. The files have to change, and a new version has to be stored.

The developer finds both `Read.md` and `read.md` in the repository. Two paths that differ only in letter case, Unicode normalization, or trailing dots and spaces are a known cause, and renaming one file fixes it. Very repetitive content is another cause. Because this plugin's marketplace is synchronized from Git, the rename is made in the repository, and the next synchronization stores the new version.